**Will Enterprise Frontier Safeguards add any work for our own staff?**

*I'm estimating the effort before we enable it on a Claude Platform workspace. Is it all handled on Anthropic's side?*

No, plan for a review duty. Enterprise Frontier Safeguards (EFS), currently in beta, always runs with Anthropic Human Review off. The moment you save EFS for a workspace, the Claude Console turns Anthropic Human Review off there. From then on, reviewing any Safety Cases that Anthropic sends you is your organization's responsibility.

So the staffing item is concrete: decide which people on your team review Safety Cases, and confirm how the cases will reach them, either through your bucket under **Safety Case and Transcript storage** or through the Safety Cases API if your organization has access to it.